# Design note: quality gates for tasks, teammates, and subagents in Claude Code

**Goal.** We want unfinished work sent back to whichever agent produced it. The mechanism is the prompt hook (`type: "prompt"`), in which a Claude model evaluates an event and returns `ok: false` with a `reason` to block.

**Prompt style.** Prompt hooks and the experimental agent hooks accept two phrasings: a rule about what to block or allow ("Block any Bash command that reads `.env` files") or a condition that must hold ("All unit tests pass"). Our gates use conditions.

**Task events.** A block on `TaskCreated` comes back to Claude as a tool error, as it does on `PostToolUseFailure`. A block on `TaskCompleted` during a `TaskUpdate` call arrives as the tool result. The turn continues in each case, and `continueOnBlock` makes no difference.

**Teammates.** `TaskCompleted` behaves differently at the end of a teammate's turn, where it matches `TeammateIdle`. By default the teammate goes idle and the reason is left in its transcript. We want the teammate to receive the reason and keep working, so we enable the field:

```json
{
  "hooks": {
    "TeammateIdle": [
      {
        "hooks": [
          {
            "type": "prompt",
            "prompt": "All assigned work is complete. $ARGUMENTS",
            "continueOnBlock": true
          }
        ]
      }
    ]
  }
}
```

**Stopping.** A single `Stop` prompt checks whether all user-requested tasks are complete, whether errors need addressing, and whether follow-up work is needed. It tells the model to answer `{"ok": true}` to allow stopping or `{"ok": false, "reason": "your explanation"}` to keep Claude working. `SubagentStop` reuses that format for subagents.